After reimaging a batch of Linux workstations, Tomasz finds that none of the data engineers can open a coding session in Claude Desktop. His provisioning script copies the company's wrapper script onto each machine, and he recently rewrote the copy step.

The wrapper is the corporate launcher, the program through which Claude Desktop on 3P starts Claude Code for Code sessions. When the launcher file is missing, or is present but isn't executable, Claude Desktop can't use it and the session doesn't start. Tomasz should look up the launcher named in the device's Claude Code managed settings, under `processWrapper` or under `CLAUDE_CODE_PROCESS_WRAPPER` in the `env` block. Then he should confirm two things on an affected workstation: that the file exists at that location, and that it can be executed. If both hold, the launcher value and the Claude Code version it runs are further causes to check.